**Q: I remember Claude Code sessions with CLAUDE_CODE_OAUTH_TOKEN set that hit a 401, seemed fine for a while, then hit 401s again. Why would a long-lived token act like that?**

That pattern fits the behavior of Claude Code before v2.1.225. Those versions could replace the value of `CLAUDE_CODE_OAUTH_TOKEN` mid-session with the short-lived access token from a stored login. Once that short-lived token expired, the session failed with 401 errors again.

From v2.1.225, Claude Code keeps sending the value you put in the variable even after a 401. If that token has expired or been revoked, create a new one with `claude setup-token` and restart with it, or unset the variable and sign in with `/login`.